**Why does the intake skill in Claude for Manufacturing sort gaps into two lists instead of just flagging a request as incomplete?**

The `customer-inquiry-intake` skill in Anthropic's Claude for Manufacturing plugin keeps two separate registers, one for "missing" fields and one for "ambiguous" fields. A missing field was never stated at all, while an ambiguous field was stated contradictorily in two places. The skill's registers reference describes these as "Two states that get collapsed into "incomplete" everywhere else," and says that keeping them apart is most of the value of a structured intake. The skill treats the two as different problems, so a single "incomplete" label would hide which kind of problem the estimator is facing on a given line of the customer's inquiry.